**Q: Voice input in Claude Code activates on the space bar. Can I move it to another key, and which kind works best?**

You can rebind it. Claude Code 2.1.71 added the `voice:pushToTalk` keybinding, which makes the voice activation key configurable in `keybindings.json`. The default for that binding is space. As for which key to choose, the changelog notes that modifier+letter combos such as `meta+k` have "zero typing interference". Binding `voice:pushToTalk` to a combination like `meta+k` is therefore the option to take if you want the activation key kept out of the way of normal typing.